Because custom tools in Claude Managed Agents (beta) run inside your own application, your code has to decide for each call whether to execute it now, confirm it first or leave it alone. It executes and returns a result for permitted calls, approves or denies pending ones before any execution, and skips refused ones. It also skips calls that have already closed, for example after an interrupt. The value that drives the first three choices is `evaluated_permission`, which holds `allow`, `ask` or `deny`.